**Who gets told before a Claude key expires: the whole team or one person?**

*I'm an admin, but my teammates create most of our keys, and I don't want a surprise outage.*

The warning goes to one person. Under the key expiration feature released on July 8, 2026 for API keys and Admin API keys, Anthropic emailed the key's creator ahead of expiration, and did so for keys with a lifetime of at least 7 days. A key that a teammate made sends its notice to that teammate, and a key with a shorter lifetime falls outside the email rule. For your own view, use the Admin API: the same release made List API Keys report each key's expiration in the `expires_at` field, which you can check on a schedule.